Claude for PowerPoint takes on the mechanical work of making a presentation: slide generation, formatting, layout and restructuring. With the add-in handling those tasks, the user can focus on the story that the deck is meant to tell. Claude accelerates the work, and the user stays in control of the output.